To see review count and cost per pull request, an admin picks "Pull request" for the cost CSV, which then lists every pull request reviewed in the selected dates on its own row. That choice arrived with Claude Code 2.1.353. The release also aimed review comments at bugs that appear when code runs, by no longer searching for errors a compiler or type checker would catch. Both changes are to Code Review, and the CSV is in its admin settings.